Some Claude projects are bundles of chats, and others are a single ongoing conversation in which Claude coordinates related work and opens a thread per task. A report built from one kind misses the other entirely, as the two sets of project IDs never overlap. In the Claude Enterprise Analytics API, the chat bundles are classic projects, served by `/v1/organizations/analytics/apps/chat/projects`, and the ongoing conversations are the new projects experience, served by `/v1/organizations/analytics/projects`. Complete coverage means querying both.